Candle makers use a small pricing helper to work out what a stack of discounts leaves them charging. The person maintaining it has decided to show Claude's reasoning above each result and needs a complete set of request values to start from.

Anthropic's Python example for streaming thinking summaries supplies them. It creates an `anthropic.Anthropic()` client and calls `client.messages.stream(...)` with `model="claude-opus-5-6"`, `max_tokens=16000`, and a `thinking` value of `{"type": "adaptive", "display": "summarized"}`. The `display` setting is what asks for a summary of the thinking.

```python
client = anthropic.Anthropic()

prompt = "A $40 candle set is 10% off with a $5 coupon. Which order costs the buyer less?"

with client.messages.stream(
    model="claude-opus-5-6",
    max_tokens=16000,
    thinking={"type": "adaptive", "display": "summarized"},
    messages=[{"role": "user", "content": prompt}],
) as stream:
    for event in stream:
        print(event.type)
```

Claude Opus 5.6 delivers the summary after its reasoning ends, so expect a pause first. Some replies contain no thinking at all.